Making sure a human gets to review the test cases is the stated aim of one TodoList entry that Claude is asked to write when building a skill in Cowork: "Create evals JSON and run `eval-viewer/generate_review.py` so human can review test cases". The request comes from skill-creator, Anthropic's skill for creating and improving skills in the claude-plugins-official repository on GitHub. More generally, it wants the core loop's steps placed on Claude's TodoList, provided Claude has one, as a guard against forgetting them.